A trainer who runs Java workshops wants to add a small demonstration program to Anthropic's client library repository. Having heard that most of the code there is produced by a tool, he needs a place where his file will be left alone, and a way to try it.

In the anthropics/anthropic-sdk-java repository, that place is the `anthropic-java-example/` directory. Most of the Anthropic SDK for Java is generated code, and hand edits to it may cause merge conflicts with the generator's changes. The generator never modifies the contents of `anthropic-java-example/`, so all files there can be freely edited or added to. CONTRIBUTING.md gives this Gradle command to run an example:

```sh
# Run an example
$ ./gradlew :anthropic-java-example:run
```

The trainer adds his program to that directory and uses the command to run an example.